Enterprise Frontier Safeguards (EFS) is a beta feature that an organization sets up for Claude Platform in the Claude Console. Its availability comes under the organization's agreement with Anthropic. Examples of the terms that can make up that agreement are the Internal use only terms, the Commercial Terms of Service, and the Service Specific Terms.